**Halfway through a task Claude Code printed something like "Switched to … because … is not available". What happened? I'm on Bedrock.**

Amazon Bedrock rejected your session's model as unavailable to your account, so Claude Code moved the session to another model to let you keep working. The message starts with `Switched to <fallback> because <model> is not available`, naming the model you're now on and the one that was refused.

If you had configured a fallback model chain, Claude Code would switch to your configured fallback instead.

The switch isn't guaranteed. Without a fallback model chain, some sessions get a failed request rather than a new model, for example a session running on a pinned model or on an application inference profile ARN.